**403 from Mantle in Claude Code. Where do I start?**

Start by reading the error text and checking whether it names an IAM action, that is, an AWS permission. That detail tells you which fix applies to a `403` from the Amazon Bedrock Mantle endpoint.

If the message names an action that begins with `bedrock-mantle:`, grant that action to the IAM identity you use with Claude Code.

A `403` that names no action is a different problem. Provided your credentials are valid, it means your AWS account hasn't been granted access to the model you requested, and you need to ask your AWS account team for access.